At the Walk level of the Deploy stage in Anthropic's article "The path to an AI-native SDLC", people still approve while Claude takes on more of the work. Claude helps diagnose CI failures and reviews every PR using the team's `REVIEW.md`. Engineers run a slash command like `/ship` to open a PR and have Claude work on review comments and failed checks. Every PR is approved by a code owner, and a hook blocks Claude's Bash deploy commands until a release manager approves.